A tech lead wanted contributors' personal claude.ai skills kept out of their terminal sessions, so he committed an off switch to the repository's `.claude/settings.json`. Teammates report that Claude Code still downloads their account skills.

The key is in the wrong file. `syncClaudeAiSkills`, which when `false` stops terminal sessions signed in with a claude.ai account from downloading that account's enabled skills, doesn't take effect in project settings. It works in user settings (`~/.claude/settings.json`), local settings (`.claude/settings.local.json`), managed settings and files passed with `--settings`.

```json
{
  "syncClaudeAiSkills": false
}
```

Each teammate can place this in a user or local file, or the organization can deploy it through managed settings. Teammates should know that with `false`, Claude Code can also move synced skills that were already downloaded to a `.trash/` folder.